# Exercises: would this follow-up request be correct?

These exercises cover server-side fallback, in beta (`server-side-fallback-2026-07-01`) on the Claude API and on Claude Models on Google Cloud (Anthropic managed). In each one, `claude-fable-5` refused partway through a stream and `claude-opus-4-8` took over, without Resumable Messages, which has different rules. The assistant turn holds these block types, and the `fallback` block marks the handover:

```text
thinking, text, tool_use, fallback, thinking, text
```

**1.** The client strips the `fallback` block as metadata and sends both `thinking` blocks.

*Answer:* Rejected. The API validates thinking by the position of the `fallback` block, and thinking from both sides fails when the block is missing.

**2.** The client moves `fallback` to the front and still sends both `thinking` blocks.

*Answer:* Rejected for the same reason. A moved block is treated like a missing one.

**3.** The next request doesn't set `fallbacks`, so the client drops the beta but keeps the block in history.

*Answer:* Not accepted. Any request containing a `fallback` block needs a `server-side-fallback` beta, whether or not `fallbacks` is set.

**4.** The client runs the early `tool_use` and adds a `tool_result`.

*Answer:* Incorrect. A `tool_use` before the last `fallback` block is left out, and it gets no `tool_result`.

**5.** Which blocks belong in the replayed turn?

```text
text, fallback, thinking, text
```

*Answer:* The first `thinking` and the `tool_use` are removed. A `redacted_thinking` or `connector_text` block ahead of the handover would be removed too. A `server_tool_use` block there would remain with its result, and it would go only if it had no result.